**Q: We build a product that would fit well inside Claude. Is there a route to getting listed, and where should we read up on setup and safe use?**

There is a route. In its April 23, 2026 announcement, Anthropic invited anyone who builds a product that would be useful in Claude to submit it to the Claude connectors directory, the catalog of outside apps that users can link to Claude. For further reading, Anthropic pointed to its Help Center. It covers getting started with connectors, along with security and privacy best practices for connecting data sources to Claude.